**Q: Review breaks the site's rules. With the review-reputation skill in Anthropic's Small Business plugin, will Claude tell me it's coming down?**

No promise of removal is made. When a review breaks platform rules, the skill tells Claude to explain the removal path to the owner honestly, and that explanation includes the fact that most removal requests are declined. This guidance sits in the skill's gotchas file, in the entry about not arguing with a reviewer in public, where the public reply itself is limited to correcting one factual point and offering a real contact route.